**How far does Claude's vision go with medical pictures?**

*I'm prototyping a study aid for nursing students on the Claude API. A teammate suggests letting users upload their own CT results for an explanation of what's wrong.*

Leave that feature out. General medical images are something Claude can analyze, which may serve your study aid. Complex diagnostic scans are a different category: Claude isn't designed to interpret CTs, MRIs, and similar scans. Whatever kind of medical image is involved, Claude's output shouldn't be treated as a replacement for professional medical advice or diagnosis. A tool that tells users what their scan means would be asking Claude for both things it isn't meant to provide.